Access, outside parties, location and retention are four things Claude is told to learn from a product team ahead of drafting a Privacy Impact Assessment. Internal access might include engineers, support staff or analysts. Outside parties could be vendors, partners or analytics services. Location covers the storage region and whether the infrastructure is new or existing, while retention asks whether there is a deletion schedule or the data lives forever. The pia-generation skill in Anthropic's claude-for-legal privacy-legal plugin gathers these under the intake heading "Who and where."